# Worked example: one organization's week in the compliance activity feed

An organization that moved from the Team plan to the Enterprise plan makes several changes. Each one maps to an activity type returned by the Compliance API at `GET /v1/compliance/activities`.

**Monday.** An administrator replaces the Claude Desktop deployment configuration, which tells members' desktop apps which inference provider to use and which desktop policies apply. The feed gains `claude_desktop_deployment_configuration_updated`. The event holds the resulting provider, status and version, the endpoint settings that changed with their host names before and after, the changed settings that run or read something on members' machines, and the changed non-URL provider, project, account or client settings. It does not hold the configuration content.

**Tuesday.** The organization adds again a domain name that it failed to prove in the time allowed. The feed shows `claude_directory_domain_removed` and, just after it, `claude_directory_domain_added` for the same name. A later check of whether the organization controls the name is `claude_directory_domain_checked`. These domain names are separate from the organization's email domains.

**Wednesday.** A member requests Verified status in the Claude directory, which opens a case and records `claude_directory_case_created`. An appeal of a directory decision would use the same type.

**Thursday.** A member replies to that open case, producing `claude_directory_case_replied`.

**Friday.** An organization admin cancels the monthly usage credit that the organization receives for upgrading from Team to Enterprise, together with the recurring monthly charge that accompanies it. The type is `claude_enterprise_upgrade_credit_updated`, and turning the credit back on would record the same type.